**Example of a Claude Code settings.json that sends API traffic through our proxy and disables auto-compact?**

Both can be done with environment variables in the `env` block:

```json
{
  "env": {
    "DISABLE_AUTO_COMPACT": "1",
    "ANTHROPIC_BASE_URL": "https://proxy.example.com"
  }
}
```

`DISABLE_AUTO_COMPACT` set to `"1"` stops Claude Code from compacting the conversation automatically, and `ANTHROPIC_BASE_URL` routes API requests through the proxy at that address; swap in your own URL. Notice that `"1"` is quoted, because every value in `env` must be a string. Variables defined this way apply to every session and to the subprocesses Claude Code launches.